`strict: true` on a tool definition turns on strict tool use, the part of Claude's structured outputs feature that holds a tool call to the tool's schema. On Claude Mythos Preview and every model numbered 5.5 or lower, a single request can carry at most 20 tools with this setting. Tools that lack `strict: true` are left out of the count, so a request's total number of tools can be higher than 20 without breaking this particular limit. Two more published complexity limits (24 optional parameters and 16 union-type parameters) and additional internal limits apply to the same request.